A retail data analyst meets two surprises with Claude in Slack. One channel still reaches a site that was blocked for the whole workspace, and after a pricing host was explicitly allowed, Claude's `POST` requests to it stopped going through.

Both match how Bundle Domains work in Claude Tag. A Bundle is a set of grants attached to a Slack channel or workspace, and a Bundle Domain allows or blocks a host. The beta organization API creates one with:

```
POST /v1/organizations/claude_tag/bundles/{bundle_id}/domains
```

A Bundle attached closer to the channel can override a block, so she should check whether the channel has its own Bundle allowing that site.

Allowing a named host covers only `GET`, `HEAD` and `OPTIONS` by default. It also stops other methods that only the environment allowed, which explains the failed `POST` requests if nothing but the environment had permitted them.